**Allowing WSL2 traffic through Windows Firewall for Claude Code and JetBrains**

Allowing WSL2 traffic through Windows Firewall is the recommended fix when Claude Code on WSL2 can't connect to a JetBrains IDE on the Windows host. It is preferred because your existing WSL2 networking mode stays as it is. The first step is finding your WSL2 subnet. Inside the WSL shell, run:

```bash
hostname -I
```

Take the first two segments of the address and append `.0.0/16`. An address of `172.21.123.45` gives the subnet `172.21.0.0/16`, which is the range the firewall rule needs.